Students at a law school clinic onboard each semester with `/ramp`, and that command, like all the others in Anthropic's legal-clinic plugin, depends on context gathered once from the professor. The gathering takes ten to fifteen minutes, according to the skill that performs it. The professor first answers questions on practice areas, jurisdiction and supervision style, then points Claude to the clinic's handbook, filing guides and local court rules. This one-time setup is the `/legal-clinic:cold-start-interview` skill, found in the anthropics/claude-for-legal repository on GitHub.